**Existing Claude API BAAs and the HIPAA-ready Enterprise plan**

A Business Associate Agreement (BAA) for Claude API usage has a scope that depends on its signing date. One signed before December 2, 2025 covers API usage only and doesn't extend to the HIPAA-ready Claude Enterprise plan. To add Enterprise plan access, the organization must sign a new BAA with its Anthropic account team. BAAs signed after December 2, 2025 can cover both Claude API usage and the Enterprise plan under a single agreement.